**How to write drug dosing details with the clinical-trial-protocol skill**

The clinical-trial-protocol skill, a Claude Code skill in Anthropic's anthropics/healthcare GitHub repository, generates preliminary trial protocols. Its Step 3 subskill (`references/03-protocol-intervention.md`) writes protocol Sections 6-7. For a drug, it instructs Claude to build the dosing part of Section 6.1 as follows.

1. Specify the dose. Give the amount in mg/kg or as a fixed mg dose. For weight-based dosing, state the calculation method, a body surface area cap (for example, "BSA capped at 2.0 m²") and rounding rules. Add the route (IV, PO, SC, IM), the frequency (QD is once daily, BID twice daily, Q3W every 3 weeks) and the duration, including cycle length and number of cycles.
2. Write instructions for the route. IV needs infusion preparation, rate or duration, pump requirements and line flushing. PO needs timing relative to meals and swallowing instructions (with water, do not crush). SC needs injection technique, site rotation and needle specifications. Name the dosing days, as in "Days 1, 8, and 15 of each 21-day cycle".
3. List required pre-medications, such as antihistamines, antipyretics, antiemetics or corticosteroids, each with name, dose, route, timing and rationale. Then list supportive care medications with criteria for use: growth factors (G-CSF, erythropoietin) and antiviral, antifungal or PCP prophylaxis.
4. Decide whether Section 6.2, Dose Modifications, is needed. It is generated only for interventions that require it, such as complex chemotherapy, immunotherapy or targeted therapy with known toxicities. Simple interventions, devices and fixed-dose drugs without modifications get this statement instead: "No dose modifications are planned for this study. If unacceptable toxicity occurs, study intervention will be discontinued per Section 7."

The skill's README warns that generated protocols do not substitute for professional biostatistician review, FDA Pre-Submission meetings or legal review.